**Letting an artifact app request notifications or float over other windows**

For a Claude artifact installed as an app (beta) to request notifications, keyboard shortcuts, an item in the menu bar or system tray, or the ability to float above other windows, the organization must allow those requests. The switch that allows them is App permissions. An Enterprise admin has to turn it on, because it starts off there; on Team plans the default is on. Either way, it works only if Install as app is also enabled in Organization settings > Artifacts.